Last spring, a developer built a sheet-music transcription helper and never specified where its inference should happen. Now a colleague is about to change the workspace's default location. The developer assumes that his helper locked in the old default on the day it was created and won't be affected.

That assumption is wrong. In Claude Managed Agents (beta), an agent whose `model` object has no `inference_geo` value has no fixed geo. Every model request follows the workspace's default inference geo as it stands when that request is served, so requests served after the colleague's change use the new default.

If following the workspace is what he wants, he can leave the field unset. To hold the agent to one geo, he pins it by setting `inference_geo` to `"us"` or `"global"` next to `id`, as in `{"id": "claude-opus-5-6", "inference_geo": "us"}`, on a model that supports the field.